**How to find the right platform name for the Claude Messages API, starting from a cloud vendor**

The Messages API is Anthropic's interface for prompting Claude models directly, suited to custom agent loops and fine-grained control. It is offered on the Claude API and through three cloud vendors. A vendor's name does not always identify one platform, so these steps turn a vendor into an exact entry.

1. **Start with the vendor.** Outside the Claude API itself, the choices are AWS, Google Cloud and Microsoft.

2. **For AWS, pick one of three entries.** Amazon Bedrock is one. Amazon Bedrock (bedrock-runtime) is a second, listed separately despite the shared name. Claude Platform on AWS is a third. Writing only "Bedrock" leaves two candidates open, and writing only "AWS" leaves three.

3. **For Google Cloud, state who manages the offering.** The product is called Claude Models on Google Cloud and has two forms, Claude Models on Google Cloud (Anthropic managed) and Claude Models on Google Cloud (Google managed).

4. **For Microsoft, use the one entry.** The platform is Microsoft Foundry.

5. **Read the support status.** Each of the three AWS entries lists the Messages API as available for all models. So do both Google Cloud forms, and so does Microsoft Foundry. The API's status is stable on every one of them.

As an example, a team that describes its setup as "Claude on Google Cloud" stops at step 3 and records either the Anthropic managed or the Google managed form. Step 5 gives the same answer in both cases: the Messages API is available, for all models.